**We're writing a thin wrapper for managing skills over HTTP. What are the basic create, read and delete endpoints for the skill itself?**

The Claude Skills API has four endpoints that act on skills as whole objects:

```
POST   /v1/skills              CreateSkill
GET    /v1/skills              ListSkills
GET    /v1/skills/{skill_id}   GetSkill
DELETE /v1/skills/{skill_id}   DeleteSkill
```

CreateSkill makes a new skill and ListSkills enumerates skills, both on the collection path. GetSkill returns the details of one skill and DeleteSkill removes one, each addressed by `skill_id`. Skills also have versions, which are managed through a separate set of routes nested under `/v1/skills/{skill_id}/versions`. Your wrapper can omit the `anthropic-beta` header, because the Skills API is out of beta.